**Q: I set up a lot of automated workflows around launch and I still check everything myself. Honestly, letting go scares me. Should I just hand it all over?**

Anthropic's Founder's Playbook warns against both extremes. It frames Launch-stage work as creating the systems, and Scale-stage work as two further steps: maturing those systems until they are fully trustworthy, and then actually trusting them. If a founder hands off too much, too fast, especially to AI-automated systems, critical decisions get made without crucial context that only the founder can provide. Holding on too long can turn the founder into a bottleneck. The guide also acknowledges that for someone hands-on since day one, the transition can be as much a psychological challenge as a structural one.